`exp` and `iat` must both appear in the assertion JWT, the identity provider token exchanged through Workload Identity Federation on Claude Platform. They point in opposite directions: `iat` cannot be in the future, while `exp` has to be in the future. Anthropic tolerates clock skew by applying a 30-second leeway, which covers these two claims and also `nbf`.